**Q: I'm starting my first app on the Claude API. Is there one standard way to structure it, or do I have to pick an architecture?**

You will often have to pick, and the choice is between two approaches: workflows and agents. A workflow is a predefined series of calls to Claude that you design to solve a known problem. An agent gives Claude a set of basic tools and expects it to plan how to use them.

Each has its own advantages and trade-offs, so they suit different scenarios. Workflows are more predictable and easier to test but less flexible. Agents cope with varied, unanticipated requests but complete tasks successfully at a lower rate. The general recommendation is to use a workflow where possible and an agent only when one is truly required.